Nine fields accompany `"type": "plugin_marketplace"` in the Claude Enterprise Plugins API: `id`, `name`, `owner`, `source`, `sync_status`, `last_sync_ended_at`, `last_sync_read_sha`, `default_installation_preference` and `created_at`. The `name` is fixed for the marketplace's lifetime, `owner` uses the same shape as a plugin's `owner`, and `source` is `manual`, `github`, `gitlab` or `public_git`.

```json
{
  "type": "plugin_marketplace",
  "id": "marketplace_01VbNcMxZaSdFgHjKlQwErTy",
  "name": "engineering-tools",
  "owner": { "type": "organization" },
  "source": "github",
  "sync_status": "success",
  "last_sync_ended_at": "2026-09-10T22:15:03Z",
  "last_sync_read_sha": "9fceb02d0ae598e95dc970b74767f19372d61af8",
  "default_installation_preference": "available",
  "created_at": "2026-06-12T08:45:00Z"
}
```